**Q: Turning effort *down* mid-conversation shouldn't hurt my cache the way turning it up does, right?**

Anthropic saw the same cache loss with both kinds of change. In its October 20, 2026 Messages API test, effort was changed at the top level of the request in a cached conversation of about 101,000 tokens: to `low` on Claude Fable 5.1 and Claude Sonnet 5.5, and to `high` on Claude Opus 5.5 and Claude Haiku 5.5. Every model read only the 20,000-token system prompt from the prompt cache and wrote the other 81,000 tokens again. The requests used no tools, adaptive thinking, the 5-minute cache, a breakpoint on the system prompt, and automatic caching. A per-message effort change in the same test wrote nothing.